Searching the web and fetching a web page are priced differently in Claude Managed Agents (beta). A search adds to the session's list cost on a per-request basis. A fetch carries no per-request charge and goes unmetered. The session's `usage` object reflects this in `server_tool_use`, its count of server-executed tool requests kept for pricing: three searches appear as `"web_search_requests": 3`, whereas `web_fetch_requests` stays at `0` even when the agent has fetched pages.